Priya is a freelance translator who pays for her own tools. She wants a paid Claude subscription for herself, and her former colleague Marcus, who manages a twelve-person agency, asks whether he should buy the same thing for his staff.

The two of them need different products. The Claude Max plan is a paid plan for individual consumers, so it suits Priya, who is signing up on her own behalf. As a new user, she can visit claude.ai, create an account and select the Max plan option during onboarding.

Marcus is part of an organization that wants to use Claude with a team. The plans for him to look at are Claude's Team and Enterprise plans rather than Max.